`query_engine.query()` is the single entry point to the multi-document RAG system in the Claude Cookbook "Multi-document agents" notebook (Python, LlamaIndex, published March 2, 2024). Here `query_engine` is the top-level engine built over the per-city agents, and the LLM is set to Claude Opus 5.5. The call takes the question as a plain string and returns a response object. The final answer text sits in that object's `response` attribute, so it is read as `response.response`.

```python
query_engine = vector_index.as_query_engine(similarity_top_k=1, verbose=True)
response = query_engine.query("Who and when was Houston founded?")
answer_text = response.response
```